**Do I need two separate agents in Claude Managed Agents, one for Anthropic's PDF skill and one for our in-house skill?**

One agent is enough. Skills, the reusable filesystem-based resources that give an agent domain expertise, are attached to the agent definition through the `skills` array that you pass to `agents.create()`, which is `client.beta.agents.create` in the Python and TypeScript SDKs. That single array can hold pre-built Anthropic skills and custom skills side by side:

```json
{
  "skills": [
    { "type": "anthropic", "skill_id": "pdf" },
    { "type": "custom", "skill_id": "skill_abc123", "version": "latest" }
  ]
}
```

The `type` field on each entry says which kind it is. The agent uses an attached skill automatically when it is relevant to the task. Agent creation uses the `managed-agents-2026-04-01` beta.